**The scope interview in the policy-starter skill**

The policy-starter skill belongs to the ai-governance-legal plugin in Anthropic's claude-for-legal GitHub repository. It produces a draft AI usage policy for attorney review, and it instructs Claude to interview the user about scope before any drafting begins. Claude is told to lay out the candidate sections as a checklist, let the user choose, and build what was chosen. The instruction on this point is short: "Do not pre-decide."

Ten sections are on offer:

1. Scope
2. Permitted and prohibited uses
3. Approval and review
4. Disclosure
5. Data handling
6. Training and certification
7. Incidents and reporting
8. Enforcement
9. Review cadence and ownership
10. Glossary

The checklist ends with a suggestion for a law firm or in-house legal team that has never had an AI policy. Its default starter pack is sections 1, 2, 3, 4, 5 and 9, and the skill suggests leaving the other four (Training and certification, Incidents and reporting, Enforcement and Glossary) out of v1. The selection still rests with the user.

Once the sections are picked, Claude is to ask a second question with two parts. The first is the audience: all staff, the legal team only, attorneys plus staff, or a case where a client-facing version is also needed. That answer drives the tone and the glossary. The second is the deployment context, which is a law firm, in-house legal at a company, a legal aid organization or clinic, or government. For an in-house team, the question also asks whether the policy covers legal alone or the whole company. The deployment context drives which model policies, meaning published policies and guidance that the draft adapts, Claude searches for.